For two months Hana, a curriculum designer, has used Claude Desktop on third-party (3P) with her school district's inference provider, and Claude has built up notes about her courses. She has put off bringing in her older claude.ai history, fearing that what Claude remembered there would overwrite the newer notes.

It won't. When the claude.ai import brings memory, it doesn't replace the notes that already exist in Claude Desktop. On version 20.10192.0 or later, if her export contains memory, she can select **Bring Claude’s memory too** in the wizard's **Review** step and keep what she has. That choice is meant only for an export she made herself, since Claude uses imported memory right away.

A colleague at another district gets a different result: his administrator has turned memory off, and where memory is off, the import doesn't bring any.